Which outside tools did the purchasing agent call last night, and were its choices any good? A developer at a machine-parts wholesaler can answer neither question. The agent reaches suppliers through the MCP connector on the Claude API.

Claude's OpenTelemetry tracing records each tool use as a span, one step in a request's trace. Two Anthropic partners pair observing with evaluating. Splunk is used to observe, evaluate and secure agents. Arize AI is a unified observability and evaluation platform for AI. Splunk's description adds securing agents; Arize AI's covers AI in general.

MCP connector tools are run by the API, so only API tracing captures them. An Admin adds an OpenTelemetry Protocol (OTLP) destination in the Claude Console or with the Admin API. API tracing also works on Claude Platform on AWS and Claude Models on Google Cloud (Anthropic managed).